**Who actually switches on HIPAA readiness for the Claude API when the agreement is custom? Is it still a button our admin clicks?**

No, Anthropic does it. HIPAA-ready Claude API access depends on a Business Associate Agreement (BAA), and there are two ways to put one in place. The self-serve path in the Claude Console is for eligible organizations that accept Anthropic's standard BAA. An organization that requires a negotiated or custom BAA contacts the [Anthropic sales team](https://claude.com/contact-sales) instead. Anthropic then executes the BAA and enables HIPAA readiness for the organization.

One condition blocks both paths. If Anthropic has a record that the organization doesn't process protected health information (PHI), a confirmation companies make to get Enterprise Frontier Safeguards, that organization can't turn on HIPAA readiness.